Ken, a backend developer at a small publisher, wants Claude in Slack to query the company's AWS resources. He has a key pair ready and asks his admin whether to hand it over or whether there is another way.

Claude Tag offers two options. An AWS SigV4 credential is the stored-key route. An AWS role connection is the alternative: Claude signs in to an IAM role with a short-lived identity token, and no access key is stored in Claude. The role's trust policy decides which tokens to accept. With either, Claude calls AWS using `curl`, an AWS SDK, or the AWS CLI. If Ken's team prefers not to store a key, an organization Owner or an admin with full Claude Tag management permission connects a standard-partition role under **Cloud roles** on the **Federated agent access** page.